# How to Lay Out the Server Side of an MCP App

MCP Apps let a Model Context Protocol (MCP) server return an interactive HTML interface, such as a form, dashboard or data visualization, that renders right in the chat of an MCP host like Claude Desktop. They suit situations where people need to work with data and a text response isn't enough. These steps cover what the server supplies.

**1. Plan two primitives.** The pattern needs a tool that declares a UI resource in its description, and the UI resource itself, which presents data as an interactive HTML interface.

**2. Write the HTML page.** The UI resource contains this page, and the host fetches it from the MCP server. Bundling the JavaScript and CSS with the page is common because it keeps things simple.

**3. Name any external origins.** Bundling isn't required. An app may load scripts and other resources from outside, from the origins specified in `_meta.ui.csp`.

**4. Request extra capabilities.** An app that uses the microphone or camera asks for them with `permissions`.

Both settings belong to the UI resource's `_meta.ui` object:

| Entry | Purpose |
|---|---|
| `csp` | Controls which external origins the app can load resources from |
| `permissions` | Requests additional capabilities, such as microphone or camera |

**5. Design for a sandbox.** Web hosts typically render the page inside a sandboxed iframe within the conversation, and the sandbox restricts access to the parent page. Write the interface so that it doesn't depend on that page.